An evaluation harness might run under its own Claude Platform account while replaying conversations recorded in production. With Claude Haiku 5.5, the thinking blocks in those recordings won't work if the harness account is neither the producing account nor linked to it. Routing each conversation back through the account that created it is the correct approach. The underlying rule is that Claude Haiku 5.5 thinking blocks are valid only in the producing account or a linked one.